A solo developer in Manchester is about to release a subscription app and has never hired a lawyer. She doesn't know where to start looking or whether a first conversation will be expensive.

When a user of Anthropic's product-legal plugin (repository anthropics/claude-for-legal) chooses "Non-lawyer without regular attorney access" during setup, the cold-start-interview skill names the professional regulator's referral service as the fastest starting point. The bodies it lists are:

- the state bar in the US;
- the SRA or Bar Standards Board in England & Wales;
- the Law Society in Scotland, Northern Ireland, Ireland, Canada or Australia;
- the equivalent in any other jurisdiction.

In Manchester, that points her to the SRA or the Bar Standards Board. The skill also notes that many offer free or low-cost initial consultations.